The 1M-token context window is one of the features available on Claude in Microsoft Foundry, the offering that serves Claude models through Azure-native endpoints and authentication. Developers have three ways to send API calls there. They can use one of Anthropic's client SDKs, write direct HTTP requests with a tool such as cURL, or run the `ant` CLI.